**Does `hook_failed` always mean my script is broken?**

*I'm seeing that reason on some Claude Code spawn requests, yet I haven't touched the hook in weeks and can't find any sign that it even ran.*

Not always. In a Claude Code self-hosted environment (public beta on Team and Enterprise plans), `CLAUDE_RUNNER_SPAWN_REASON` set to `hook_failed` means your orchestrator reported that the previous spawn request failed and can be retried. The `spawn-runner` hook, which starts runners on demand, may have exited 1, or it may still have been running when `--hook-timeout` ended.

The same value appears when the orchestrator returns a request to Anthropic without running the hook, for example while the orchestrator is stopping. A `stop: handing back session=` log line identifies that stopping case. The variable requires Claude Code v2.1.318 or later on the orchestrator.